A cost of 0 appears next to all 10 entries in the quickdesign skill's table of MCP tools. QuickDesign chose to start with read-mostly tools so that its OAuth login and the transport layer would be battle-tested before any paid image, video or ad generation is exposed. This first stage of the rollout of QuickDesign's remote MCP server is called Phase 1.